**What am I signing up for with `thread`?**

*Saw a `thread` field in a Claude API request. Can I just add it and leave everything else alone?*

Not safely. `thread` is the request field that configures a message thread, which lets each call after a conversation's first send only new messages. A thread brings its own rules: it holds certain request fields fixed, it doesn't support some features, and it has its own errors. The fixed fields clash with changes made mid-conversation, such as routing to another model or editing `system` or `tools`. Take the request shape from the Message Threads documentation instead of guessing it. An SDK helper exists for threads, and a helper or tool runner can add `thread` by itself, so inspect a request as sent.